**Which endpoints manage the GitHub repos on a Claude Tag Bundle?**

Use the Bundle repositories endpoints of the Claude Tag API, which is in beta and open to Claude Enterprise organizations only. They get and update the GitHub repositories of a Bundle, which gives Claude that access wherever it is attached in Slack. In the Python SDK, pass the Bundle's `capp_` ID:

```python
client = anthropic.Anthropic()

current = client.beta.organization.claude_tag.bundles.repositories.retrieve(
    "capp_011CZkZjLP1cWxj5EtMmdgbq"
)

result = client.beta.organization.claude_tag.bundles.repositories.update(
    "capp_011CZkZjLP1cWxj5EtMmdgbq",
    repositories=["acme-labs/*", "acme/api", "acme/web"],
)
```

Put an Enterprise Admin API key in `ANTHROPIC_API_KEY`, with `read:claude_tag` for reading and `write:claude_tag` for changing. An update replaces each list you send and keeps the other, so this call replaces the write access list and leaves `read_only_repositories` as it was.